**Q: I assumed all chat usage lands under `chat` and all Cowork usage under `cowork`, but I'm seeing a `chat_cowork_unified` row. What's in it?**

That assumption fails for some members. On the Claude API's beta endpoint `GET /v1/organizations/analytics/usage`, the product value `chat_cowork_unified` stands for Chat and Cowork unified, which is Cowork's features inside claude.ai chat. When a member has it turned on, their chat and Cowork usage is reported under `chat_cowork_unified` instead of `chat` or `cowork`. Looking only at the `chat` and `cowork` rows misses those members' usage.

Filtering has a restriction: `chat_cowork_unified` is accepted as a `products[]` filter value only where Chat and Cowork unified is available.